An engineer at an online store has a checkout spread over several pages. Each time a shopper moves to the next page, the support agent who was guiding them on a shared view gets cut off. The Zoom plugin's Form Completion Assistant use case describes this as "Multi-page forms lose session." The session is a co-browsing session, in which the agent sees the customer's form through the Zoom Cobrowse SDK.

The solution the use case gives is session persistence across page navigation, switched on in the settings object:

```javascript
const settings = {
  multiTabSessionPersistence: {
    enable: true
  }
};
```

The setting is named `multiTabSessionPersistence`, and its `enable` property is set to `true`. The use case belongs to the partner-built Zoom plugin for Claude in the anthropics/knowledge-work-plugins repository.